The maintainers of an open-source charting library want an agent to review a repository that many volunteers can commit to. One maintainer proposes turning off a server option so that nothing the volunteers write can steer the agent.

On self-hosted Claude Managed Agents, that option doesn't go so far. Anyone who can commit to an attached repository can instruct the agent through the skills in its `.claude/skills` directory. Setting `git.repository_skills` to `false` only stops the server from pointing agents to those skills. Agents can always read them.

The check therefore belongs before the session starts. The maintainers look at who can commit to the repository, and then decide whether to attach it as a `github_repository` resource.